**Q: Which fields are mandatory when creating a Claude API user profile, and what else can go in one?**

Only one case has a requirement: an end customer who buys API access from you needs `access_type` set to `passthrough`. All other fields on `POST /v1/user_profiles`, the call that registers an end customer for request attribution, are optional.

Alongside `access_type`, the request accepts `name` and `metadata`. It also accepts an `external_user_details` object with these seven fields:

- `entity_type`
- `country`
- `reference_id`
- `onboarded_at`
- `account_status`
- `name_hash`
- `email_hash`

The Create a user profile API reference gives the type, format and length limit of each.